Switching to another host gets Zoom meeting creation going again after it stops at 100/day, since that cap is counted per user. Errors from simultaneous DELETE calls against one user clear up when those calls are issued in sequence rather than in parallel. Both remedies are given in the "Common Gotchas" table of the Zoom plugin's REST API rate-limits reference in Anthropic's knowledge-work-plugins repository.